# Office Agent, Claude Science and web search in a user activity row

The List User Activity endpoint, `GET /v1/organizations/analytics/users`, gives Claude Enterprise organizations activity metrics for each member. It needs an API key with the `read:analytics` scope. Each entry in the returned `data` array groups most of its numbers into product objects, and two of these cover Office Agent and Claude Science.

Office Agent activity appears under `office_metrics`, which is divided by Office product. Its four members are `excel`, `outlook`, `powerpoint` and `word`, and all four have the type `AnalyticsOfficeProductMetrics`. That shared type has six fields: `connectors_used_count` (MCP connector invocations), `skills_used_count` (skill invocations), `message_count`, `distinct_connectors_used_count`, `distinct_session_count` and `distinct_skills_used_count`. A member's skill invocations in Word are therefore read from `office_metrics.word.skills_used_count`.

Claude Science activity appears under `science_metrics`. A delegation is a handoff to a specialized agent, and `delegation_count` tallies them. `remote_compute_job_count` is the number of remote compute jobs launched from Claude Science sessions, `message_count` is the messages sent in those sessions, `skills_used_count` is the total skill invocations, and `distinct_session_count` is the number of distinct sessions.

Some of these distinct counts carry two caveats. The distinct connector and session counts in each Office object, and the session count in `science_metrics`, are approximate in date-range mode (a request for a span of days instead of a single `date`), with a typical error below 2%. The same fields are null on aggregated rows where a distinct count cannot be computed.

Web search is reported outside the product objects. `web_search_count` is a top-level number on each row and holds the number of web searches performed.